**Someone told me a Miro employee uses Claude Cowork to get ready for performance reviews. True?**

It is. Betty Woods, Scaled Success Lead for Global Programs at Miro, told Anthropic that she built skills in Claude Cowork that pull coaching themes and wins from her internal and external meetings, which she tracks for performance reviews. She said of Cowork, "It even acts as my career coach." Woods mentioned this while describing her wider setup, a Cowork project loaded with her team's strategy, its links to specific OKRs and her communication styles, in Anthropic's customer Q&A "How Miro's champions run their week with Claude Cowork."